Writing her first browser video app for a chess club, Aiko puts the line that fetches the camera-and-media object at the top of her setup code, right after creating the client. That order is wrong for the Zoom Video SDK for Web. `VideoClient.getMediaStream()` returns the `Stream`, the object for media operations, and the API reference in the partner-built Zoom plugin for Claude marks it with a warning: "Get media stream (AFTER join!)". It must be called after joining the session, not before. Aiko therefore creates the client with `ZoomVideo.createClient()`, initializes it with `init`, joins with `join(topic, token, userName)`, and only once she is in the session asks for the stream.

```typescript
// only after the session has been joined:
const stream = client.getMediaStream();
stream.startVideo();
```